# Decision Guide: Where to Put Information in Linear

The Linear GraphQL API offers several homes for written material, links and files. This guide draws on the linear-api skill reference in Anthropic's claude-tag-plugins repository.

**Is it a piece of writing for a project or team?** Make a document. Its `content` is Markdown, and `documentCreate(input: {title, content, projectId | issueId})` ties it to either a project or an issue. Find documents with `documents(filter, first)` or `document(id)`.

**Is it news about how a project is going?** Post a project update, Linear's status-update post, with `projectUpdateCreate(input: {projectId, body, health})`. Each post exposes `body`, `health`, `user`, `project` and `createdAt`, and can be read with `projectUpdates(filter)` or `projectUpdate(id)`.

**Does it span several projects?** Look at initiatives, the cross-project groupings read with `initiatives(filter)` or `initiative(id)`.

**Does it live at an external URL, like a PR, a doc or a ticket?** Attach it to the issue with `attachmentCreate(input: {issueId, title, subtitle, url, iconUrl, metadata})`. Because `url` is unique per issue, a second call with the same URL updates the attachment. The short form is `attachmentLinkURL(issueId, url, title)`. Typed links include `attachmentLinkGitHubPR(issueId, url)`, `attachmentLinkGitLabMR`, `attachmentLinkSlack` and `attachmentLinkZendesk`. To look attachments up, use `attachment(id)` or `attachmentsForURL(url)`.

**Is it a binary file?** Request a pre-signed upload URL with `fileUpload(contentType, filename, size)`, which returns:

```graphql
{ uploadFile { uploadUrl assetUrl headers } }
```

PUT the bytes to `uploadUrl`, then refer to the file by `assetUrl`.